**Q: Our admin added BigQuery to Claude Tag this morning, and I've got a long thread with Claude that started yesterday. Will Claude just start using it there, or do I have to throw the thread away and start over?**

You can keep the thread, but you need to name the service. In Claude Tag, new threads pick up the BigQuery connector on their own. In a thread that already existed, ask Claude to use BigQuery by name, for example by telling @Claude to use BigQuery for your question. Starting a new thread also works. Either way, the thread has to be in a channel where the BigQuery connector is on.